**Experienced plugin author here. My command file has clean frontmatter and no literal shell command, only a spot filled in by an argument. Does the body matter for `reach`?**

It does. The Claude Enterprise Plugins API rates a version `privileged` in `reach` (its one-value summary of how far a version reaches) when the version isn't `remote` and one of its skills or commands contains shell-command syntax below the frontmatter. Text that an argument or a plugin option can turn into such a command counts as well, so your placeholder qualifies if an argument could make it one.

The reason is timing and location. Claude Code can run such a command before it sends the text to Claude, and it runs where the member's session runs, which can be the member's own computer.